**Design note: embedding calls and persistence in `SummaryIndexedVectorDB`**

The Claude Cookbook guide to Retrieval Augmented Generation (RAG), published July 2, 2024, includes a small Python class, `SummaryIndexedVectorDB`, that stores embeddings (numeric vectors representing text) for chunks enriched with summaries. This note covers how it calls Voyage AI and what it keeps on disk.

**Documents are embedded in batches.** Texts are sent in slices of 128 through `self.client.embed(texts[i : i + batch_size], model="voyage-2").embeddings`. Looping over the slices allows more than 128 documents to be indexed, and a final flattening step merges the per-batch lists into one.

**Queries are embedded once.** A dict named `query_cache` maps query text to its embedding. On a miss, `search` embeds the query with `voyage-2`, matching the document model. On a hit, it reuses the stored vector and makes no embedding call. Every completed search calls `save_db()`, so the cache survives between sessions.

**One pickle file holds the state.**

```python
def save_db(self):
    data = {
        "embeddings": self.embeddings,
        "metadata": self.metadata,
        "query_cache": json.dumps(self.query_cache),
    }
    os.makedirs(os.path.dirname(self.db_path), exist_ok=True)
    with open(self.db_path, "wb") as file:
        pickle.dump(data, file)
```

The directory is created if it is absent. The cache is converted to a JSON string before pickling, so `load_db()` works in two stages: `pickle.load` recovers the dict, and `json.loads(data["query_cache"])` recovers the cache.

**Missing state raises an error.** Two `ValueError` checks cover the empty cases. Searching with no embeddings loaded raises "No data loaded in the vector database." Calling `load_db()` when the pickle file does not exist raises an error that directs the caller to `load_data` to create a new database.